**What does the marketing-campaigns skill in commerce-agents actually handle?**

It is one of the merchant agent's skills in the GitHub repository anthropics/commerce-agents, defined in `merchant-agent/skills/marketing-campaigns/SKILL.md`. The merchant agent is the one a business's staff use to run the back office. The skill covers four jobs. The first is drafting campaigns and ads as staged drafts, including acquisition and seasonal pushes, win-backs, and pre-arrival, presale and last-call sends. The others are choosing audiences and placements by intent, allocating budget across campaigns, and reviewing campaign results with their attribution caveats. According to its description, the skill is not needed for listing copy or for overall performance questions.